**Q: Just hacking together an MCP server for myself over the weekend. What setup?**

Use local stdio. For a personal prototype, the decision matrix in Anthropic's build-mcp-server skill recommends a local stdio deployment, meaning a script launched via `npx` or `uvx` on your own machine, and it lists the tool pattern as "Whatever's fastest." The same skill warns that local stdio is not recommended for distribution: users need the right runtime and you can't push updates. If the prototype later needs to reach other people while running locally, the skill points to MCPB, a local server bundled with its runtime, as the upgrade path.